`setup-zoom-webhooks`, the webhook reference skill of the partner-built Zoom plugin in anthropics/knowledge-work-plugins, declares five trigger phrases under the `triggers` key of its front matter. They are "zoom webhook", "webhook signature", "x-zm-signature", "event subscription" and "recording completed webhook". The third is the name of the HTTP header that carries a Zoom webhook's signature.

```yaml
triggers:
  - "zoom webhook"
  - "webhook signature"
  - "x-zm-signature"
  - "event subscription"
  - "recording completed webhook"
```